A broadcaster's front-end developer, Diego, wants participants' video and shared screens to appear in his company's own Windows layout. He needs to find which part of Zoom's toolkit handles that.

The navigation guide in the partner-built Zoom plugin (Anthropic's knowledge-work-plugins GitHub repository) points to `ICustomizedUIMgr`, the Level 1 service for Custom UI Mode in the Zoom Windows Meeting SDK. Like the other Level 1 services, it is reached from the global factory functions in `zoom_sdk.h`.

Three Level 2 objects sit beneath it: `ICustomizedVideoContainer`, `ICustomizedShareRender` and `ICustomizedImmersiveContainer`. The guide marks each of them "factory-created" instead of giving it the `[LEAF]` tag that marks end points elsewhere in the tree. Diego therefore begins at `ICustomizedUIMgr` for the video container, the share render and the immersive container.